# Briefing: Validation Tools for Codes and Providers

**Subject.** The "Healthcare MCP Tool Reference" is the file `references/tools.md` inside the Prior Authorization Review Skill, part of Anthropic's anthropics/healthcare repository on GitHub. It summarizes the tools of the Clinical Trials, CMS Coverage, ICD-10 and NPI MCP connectors. Most of those tools search, list or retrieve. Two of them are built to validate, and each can handle several items.

**Diagnosis codes.** `icd10_validate`, in the ICD-10 connector, takes one or more codes and tests them for correctness and for billability. Its intended use is pre-submission claim validation.

**Provider numbers.** An NPI is a provider's 10-digit number. `npi_verify_credentials`, in the NPI connector, validates NPIs in batch and makes two checks: whether the format is valid, and what the registration status is in NPPES.

**When a number has to be found.** `npi_search_providers` locates providers by name, location, specialty or organization. It supports wildcards and has a filter that separates individual providers (NPI-1) from organizations (NPI-2).

| Tool | Input | Checks |
|---|---|---|
| `icd10_validate` | One or more ICD-10 codes | Correctness, billability |
| `npi_verify_credentials` | A batch of NPIs | Format validity, NPPES registration status |

**Limits.** The skill generates draft recommendations only. Appropriate professionals must review and confirm each AI-generated recommendation before it becomes a final decision.